**Q: Commands for Claude apps gateway's IAM role on EKS?**

The gateway uses IRSA, which links an IAM role to a Kubernetes service account. Start from the AWS example's two IAM policy documents, `bedrock-invoke.json` and `secrets-read.json`. Convert them to managed policies, create the namespace, and let `eksctl` create the role:

```bash
BEDROCK_POLICY_ARN="$(aws iam create-policy --policy-name claude-gateway-bedrock-invoke \
  --policy-document file://bedrock-invoke.json --query Policy.Arn --output text)"
SECRETS_POLICY_ARN="$(aws iam create-policy --policy-name claude-gateway-secrets-read \
  --policy-document file://secrets-read.json --query Policy.Arn --output text)"

kubectl create namespace claude-gateway
eksctl create iamserviceaccount --cluster <your-cluster> --region "$AWS_REGION" \
  --namespace claude-gateway --name gateway --role-name claude-gateway \
  --attach-policy-arn "$BEDROCK_POLICY_ARN" \
  --attach-policy-arn "$SECRETS_POLICY_ARN" \
  --approve
```

The cluster must already have an IAM OIDC provider. Drop the secrets policy if the pods don't read AWS Secrets Manager themselves. These Bedrock-scoped permissions differ from those of a Claude Platform on AWS upstream.